**Who can run code on a Claude Code self-hosted runner**

Self-hosted environments for Claude Code are in public beta on Team and Enterprise plans. They run Claude Code cloud sessions on runners, which are processes that an organization deploys inside its own network. A runner executes arbitrary, model-directed code on behalf of every person who can dispatch a session to its environment. The operator therefore needs to know who those people are, and to harden the deployment, before connecting it to production systems.

Dispatch has no per-environment access control. Every member of the Anthropic organization can send a session to any of the organization's environments. The group grows when an Owner routes Claude Tag channels to an environment: anyone whom the Claude Tag access setting admits can then start channel sessions there. By default, that setting admits anyone in the connected Slack workspace, including people with no Claude account. Each runner host is reachable for code execution by this whole group, so it should hold only data and credentials that all of them are allowed to read.

Two nearby controls are easy to misread as dispatch restrictions. The runner flag `--lock-to-account` bounds which account's sessions a particular host executes, yet the set of people who can dispatch into the environment stays the same. The second control acts on the environment picker. An Owner can hide Anthropic-hosted environments for the whole organization from the **Cloud environments** page at claude.ai/admin-settings/cloud-environments, which leaves self-hosted environments as the only option. That setting changes what the picker offers, and any organization member can still dispatch to any of the self-hosted environments.